**I assumed Claude verifies the tenant ID it puts in the assertion, so I can treat it as proof the user belongs to that tenant. Right?**

No. In Enterprise Managed Auth for Claude connectors (Team and Enterprise plans), the `aud_tenant` claim of the identity assertion, the signed JWT your authorization server receives, carries your own ID for the customer's workspace, meaning their tenant in your product. It exists for cases where `iss` alone doesn't identify a single workspace. An administrator types the value in: in Claude for Claude-issued assertions, and otherwise in their identity provider if it has such a field. Claude doesn't check what was entered. Use `aud_tenant` only to pick the workspace, and then run the full validation against that workspace's trusted issuers.